MCPToolset is the object that tells the MCP connector, a beta feature of the Claude Messages API, which tools of a remote Model Context Protocol (MCP) server are switched on and how each one is set up. It goes in the request's `tools` array. Two fields are required: `type`, whose value must be `mcp_toolset`, and `mcp_server_name`, which must match a server name in `mcp_servers`. Four more are optional: `default_config`, `configs`, `cache_control` and `tools`.

```json
{
  "type": "mcp_toolset",
  "mcp_server_name": "example-mcp",
  "default_config": {
    "enabled": true,
    "defer_loading": false
  },
  "configs": {
    "specific_tool_name": {
      "enabled": true,
      "defer_loading": true
    }
  }
}
```